**Someone told me the writing feedback skill in the Law Student Plugin flat-out refuses to rewrite drafts, even if you ask. True?**

That's accurate. `/law-student:legal-writing [path-or-paste]` is the strictest learning-mode skill in Anthropic's claude-for-legal Law Student Plugin. It accepts any draft, given as a file path or pasted text, reads it, and gives structural feedback on what is weak. It never rewrites. If you ask for a rewrite, you get a polite refusal along with an offer of more specific structural feedback. The plugin's README describes this behavior as intended: "This is a feature."